A site reliability engineer has Claude Code grinding through a long cleanup when a page comes in, and he needs that terminal for something else. Quitting would abandon the work.

The command `/background [prompt]`, with the alias `/bg`, detaches the current Claude Code session to run as a background agent and frees the terminal. The optional prompt sends one more instruction before detaching:

```
/background run the test suite when the cleanup is finished
```

To monitor the detached session later, he runs this from his shell:

```
claude agents
```

A related command suits a different goal. `/background` moves the whole session out of the terminal. If he wanted to keep the current session running in front of him and have a copy of the conversation work separately, he would use `/fork`, which copies the conversation into a new background session.